The `line` field in the Claude Models API names the model line that a model belongs to. Claude Opus 4.5 and Claude Opus 4.6, for instance, both return `opus`. A model outside every line returns `null`. The field has been part of `GET /v1/models` and `GET /v1/models/{model_id}` responses since October 1, 2026, and its purpose is to let you group models without parsing their IDs.